`project_ids[] does not take this kind of project yet.` begins the 400 `invalid_request_error` message that the Claude Compliance API sends when `GET /v1/compliance/apps/sessions/remote` receives the ID of a classic project. That endpoint lists remote sessions, which run in the cloud, and its `project_ids[]` filter accepts only projects in the new projects experience. The workaround is to drop the filter and compare each session's `claude_project_id` with the classic project's ID. Be aware that the list returned without the filter omits some sessions.